A per-request `tls handshake failed` in the proxy log of an MCP tunnel in Claude Enterprise shows that Anthropic rejects the proxy's certificate. Check each of these causes:

- The CA (certificate authority) isn't active on the tunnel.
- The route name contains an underscore.
- The server certificate has expired.
- A certificate that you supply yourself misses a requirement.

One line with this message during a reconnect is expected and points to none of the four.